Imagine a stream that drops in the middle of a Claude Managed Agents turn, and a Go function following the events that simply returns. Custom tool execution by the SDK ends along with it, although the turn is unfinished. The function must reconnect until the turn ends, because of how the two parts share a cancellable context:

```go
runCtx, stop := context.WithCancel(ctx)
go func() {
    defer stop()
    followSession(runCtx) // your event loop
}()
```

That same `runCtx` is the first argument of `client.Beta.Sessions.Events.NewToolRunner`, so cancelling it stops the session tool runner.